The file `discovery.md` is a reference document of the build-connector skill in Anthropic's Small Business plugin. It sets a fixed order for Claude to follow when looking for a way to connect a tool that a business owner has named. Claude's native connectors come first, Zapier connections second, and a documented vendor API after that. Once one of the file's sections turns up a match, Claude is told to stop and leave the other paths unexplored. The file's stated reason is that most of the time something already exists, and finding it takes ten minutes against an hour of building.